**Absent name fields for newly installed Claude Code plugins**

A query that filters Claude Code's exported OpenTelemetry records for the placeholder `third-party` will match masked plugin loaded events but not the records of installations. When a plugin from outside the official marketplace tier is installed and `OTEL_LOG_TOOL_DETAILS=1` is not set, the name fields are simply missing from the record rather than holding a placeholder. The record that behaves this way is the plugin installed event.